An observability platform, in Anthropic's article "Don't let infrastructure slow down your agent build" (December 14, 2026), provides a schema for processing agent transcripts. A transcript records each tool call the agent made, what came back, and what it decided next. Each one can be written to durable, searchable storage with its test case or real-data ID and the versions of everything that produced it. Without the platform, an eval or production failure can't be explained or fixed. Experts also review the agent's work there, since engineers can't judge whether a case was resolved correctly and experts won't read raw JSON.